**Are `Init:CrashLoopBackOff` and `CrashLoopBackOff` handled the same way?**

*Helm rollout of a Claude Enterprise MCP tunnel. I assumed both mean reading the tunnel client's log.*

They point to different containers. For `Init:CrashLoopBackOff` or `Init:Error` on a new pod, read `check`:

```bash
kubectl -n mcp-tunnel logs <pod> -c check
```

A certificate error there sends you to the causes of `tls handshake failed`. For any other error, correct the value it names and apply the change.

Plain `CrashLoopBackOff` calls for two logs:

```bash
kubectl -n mcp-tunnel logs <pod> -c tunnel-client --previous
kubectl -n mcp-tunnel logs <pod> -c mcp-proxy --previous
```

Correct the value that the error names, then apply the change. The commands assume the install name `mcp-tunnel`.